When a Claude model's capabilities rise substantially above those of earlier generations, misuse of that model carries more risk. Strength in cybersecurity, scientific reasoning, agentic workflows, or software engineering can all contribute. Anthropic may respond by placing the model in a category with extra safeguards or other treatment, which includes specific data handling, privacy, and access policies. Models placed in that category, such as Claude Fable 5 and Claude Mythos 5, are called Covered Models.